**Q: I assumed every `abovePrompt:` action in Claude Code goes in an `AbovePrompt` block. Is that right for `abovePrompt:focus` too?**

No. `abovePrompt:focus` and `abovePrompt:toggle` both apply in the `Chat` context, the main chat input area, so bind them in a `Chat` block of `~/.claude/keybindings.json`. This example binds Ctrl+E to move focus into the band:

```json
{
  "bindings": [
    {
      "context": "Chat",
      "bindings": {
        "ctrl+e": "abovePrompt:focus"
      }
    }
  ]
}
```

The band above the prompt is the shared strip where mods draw buttons, input fields and selects. The remaining above-prompt actions apply in the context of whatever holds keyboard focus in the band or a pane: `AbovePrompt` for the band or one of its buttons, `AbovePromptInput` for an input field, and `AbovePromptSelect` for a select, for example.